**The trust that `admin` requires**

`admin` is the highest single sign-on role on a self-hosted Claude Managed Agents server, and it carries an ability that is easy to overlook: an administrator can start a session that uses any user's vault. For that reason, the role belongs only with identity provider groups that you trust with every user's MCP tokens. Map it to exact group names in the issuer entry's `roles` list.